**Assume the uploader shaped what you are reading (Inference hooks file checks, beta)**

Malformed bytes, or bytes designed to damage a parser, can reach the AI security server that a Claude Enterprise organization runs for Inference hooks, because the uploaded file is passed along without being checked. The description of the upload is no more reliable: the sender picks the name, which Anthropic may clean or shorten, and has influence over the reported type and size, so any of them can differ from the actual file. The fields involved are `content.data`, `file_name`, `media_type`, and `size_bytes`, all inside the `file` object of the upload request called a file frame.